Repeated calls for the same document can show up in an agent's log when older results vanish from context before the agent is done using them. For a local file, the second read costs almost nothing. For an API that is slow or rate-limited, the repeat call is a real expense. These extra calls are a possible side effect of the Claude API's tool-result clearing edit, `clear_tool_uses_20250919`, which is enabled with the beta `context-management-2025-06-27`.